Before loading a large configuration onto one agent in Claude Managed Agents, count what it contains. Twenty MCP server connections is the ceiling, and no two of them may share a name. Skills can number up to 500 and tools up to 256. Arbitrary key-value pairs are limited to 16, with keys of 64 characters or fewer and values of 512 or fewer. These counts map to the `mcp_servers`, `skills`, `tools` and `metadata` fields of `agents.create()`.